**1280×720: a safe default for Claude API images**

1280×720 is a safe default size for images sent to the Claude API, capping one near 1,200 tokens under the current formula. It helps because vision inputs, both images and PDFs, are tokenized by pixel area at about one token per 28×28 patch. Resolution sets the cost, and information content does not. The general rule is to pre-downscale to what the task needs. The formula should be verified in the Vision docs before budgets depend on it.